A plant-care app is written in Swift, and its advice screen already talks to a model through Apple's `LanguageModelSession` API. The developer wants Claude to answer those questions while the code stays in the style that it has now.

Anthropic's Apple Foundation Models library fits. It is a Swift package for using Claude through Apple's `LanguageModelSession` API, so the app reaches Claude by way of the interface that it is already built on.

The package belongs to Anthropic's libraries and integrations, a category that exposes Claude inside another framework's API surface rather than through the Messages API directly. It is therefore not a general-purpose Messages API client. If the plant-care company later builds a server that needs such a client, it should use one of Anthropic's client SDKs: Python, TypeScript, C#, Go, Java, PHP, Ruby, or Rust (in beta).